**Managed-agent cookbook directories in claude-for-legal**

A managed-agent cookbook in Anthropic's `claude-for-legal` GitHub repository is a directory at `managed-agent-cookbooks/<name>/`, and the repository has five of them. The repository's `CLAUDE.md` lists what each directory holds: `agent.yaml`, which is the orchestrator; the `subagents/*.yaml` files, which are the leaves; `steering-examples.json`; and a `README.md`.

```
managed-agent-cookbooks/<name>/
  agent.yaml
  subagents/*.yaml
  steering-examples.json
  README.md
```